**On-call scenario: an idle log's checkpoint has an unfamiliar signature**

Picture a morning alert from the job that verifies your organization's Access Transparency log, the beta transparency log served by the Compliance API. No events were recorded overnight and the tree size is unchanged, yet the latest checkpoint (the signed summary of the log) now names a key hash your tooling does not hold.

**First question: is today a switch date?** When a new key takes over from the ECDSA key, Anthropic begins signing with it and, the same day, reissues each organization's most recent checkpoint under it. Logs that have not grown are included, so a quiet log can legitimately show a new signer.

**Second question: does the published table list the key?** Look it up in Anthropic's published key fingerprints table. Seeing the key in `GET /v1/compliance/transparency_log/keys` does not settle the matter. The table sits outside the API, beyond the reach of the serving path, and a key missing from it is not legitimate regardless of what the endpoint returns.

**If the key is listed and you run `axt-verify`:** upgrade. Keys are built into each release and are never fetched from the API, so a release without the key in use ends with exit status `1`. Anthropic publishes the release with the new key on the switch date itself, which makes that the day to upgrade. Running the matching release clears the failure.

**If a checkpoint still fails its signature check:** count it as a verification failure. Report it to your Anthropic account representative or to Anthropic support at https://support.claude.com.